With Legacy ZDR, acceptance has an immediate and broad reach. Accepting the terms for end-customer zero data retention (ZDR) in Anthropic's Verification Portal turns on access with ZDR to the Claude models those terms cover. That access spans every workspace without 30-day retention in the organizations serving your customers, so review how to separate eligible traffic before you accept. Claude Models on Google Cloud (Google managed) carries a related warning: accepting can also give ZDR to a whole linked Google Cloud project.